**Why are the ingest options for the `mue` table so fiddly?**

The file behind it has an awkward start. In the fraud-detection skill of Anthropic's anthropics/healthcare repository, the source file for the `mue` reference table opens with a multi-line quoted AMA copyright cell, encoded in Latin-1, as row 1. Row 2 is the header, and it contains an embedded newline in `"HCPCS/\nCPT Code"`.

The skill handles this with these options, including explicit columns:

```
opts: {skip:2, encoding:'latin-1', strict_mode:false, columns:{…}}
```

A `select` is also applied. It parses the `mai` value as an integer out of strings like `"2 Date of Service Edit: …"`.